**A complaint about two dots**

Mei is a QA engineer packaging test helpers for her group. She checks her plugin catalog before sharing it and the check rejects an entry:

```
Path contains "..": ./../plugins/my-first-plugin
```

The catalog is a Claude Code plugin marketplace, and the message comes from `claude plugin validate`, the shell command that checks `.claude-plugin/marketplace.json` and each plugin entry in it. When a relative `source` contains `..`, validation reports the entry as invalid, with a message that begins `Path contains ".."` followed by the offending path.

Mei had assumed the path started inside `.claude-plugin/`. It starts at the marketplace root, the directory that contains `.claude-plugin/`. She changes the value to `"./plugins/my-first-plugin"` and runs the check again:

```bash
claude plugin validate ./my-marketplace
```